**Placement guide: where an instruction for Claude Opus 5.6 belongs**

For applications on the Claude API, the location of an instruction matters alongside its wording. Four cases come up with Claude Opus 5.6.

**At the start of the system prompt: research focus.** With search or document tools, Claude Opus 5.6 sometimes reads more than Claude Opus 5.5 would, or more than the job calls for. If that happens in non-coding work, lead with this text, which isn't recommended for coding:

```text
Keep each tool output small. Use narrow search terms and print only the few lines or the one section you need. Widen only if the first look misses. The reader sees only your final answer, not your research, so anything you found and left out is lost to them.
```

**In the system prompt: plan before tools.** When a Claude Opus 5.6 coding agent makes tool calls without first stating its plan, add the text below. In Anthropic's testing it reliably produced the plan first and raised output tokens by about 10 percent.

```text
Before you start, tell the user in a sentence or two what you plan to do. While you work, give the user a short update alongside your next tool call whenever you start a major new part of the work, change your plan, or launch something slow.
```

**In a new message: conversations already underway.** Both edits above apply to new conversations. A mid-conversation edit to the system prompt can fail the prefix check and return a 400 error, so a running conversation receives the instructions in a new message.

**In a system message after tool results.** A system message is one placed within the conversation history. If Claude Opus 5.6 ignores one that follows tool results, begin it with an introductory line.